**Am I right that the Padlet connector can look inside attachments, not just post text?**

Yes. The Padlet connector for Claude reads, searches, and summarizes the content of a padlet, which is one of Padlet's collaborative boards, and that coverage extends to attachments. It offers AI analysis of image, video, audio, and document attachments. One of its listed tools is `analyze_post_attachments`. For example, if students have uploaded photos and recordings to a class board, you could ask for a summary of the board that takes those files into account along with the written posts.